**The `enroll_end_user` action type**

`enroll_end_user` is the `type` value of the `BetaUserProfileEnrollEndUserAction` object, the action documented for the Create Action URL endpoint in the Claude API's beta user profiles API. With this action, the end user that the user profile represents enrolls in a program. The object is passed as the value of the `action` body parameter:

```json
{"type": "enroll_end_user"}
```